**`BetaMessage.ContextManagement` (Anthropic C# SDK, beta)**

`BetaMessage.ContextManagement` is a nullable field on a beta Claude API response that carries context-edit metadata. It is separate from `Content`, the list of response blocks. Because it can be null, test it with a pattern such as `is { } ctx` first. `ctx.AppliedEdits` lists the edits that were applied, and each edit's `ClearedInputTokens` gives the number of tokens cleared.

```csharp
if (resp.ContextManagement is { } ctx)
{
    foreach (var edit in ctx.AppliedEdits)
        Console.WriteLine($"cleared {edit.ClearedInputTokens} tokens");
}
```